One Go variable can both describe the JSON you want from Claude and receive it. With this beta form of structured outputs, the Claude Go SDK generates and transforms a JSON schema from a tagged struct, then unmarshals Claude's reply into the variable whose address you passed, so the returned message can be discarded. The address goes in `Schema` of `anthropic.BetaJSONOutputFormatParam`, nested in `anthropic.BetaOutputConfigParam`, in a `client.Beta.Messages.New` call.

```go
type ContactInfo struct {
	PlanInterest  string `json:"plan_interest"`
	DemoRequested bool   `json:"demo_requested"`
}

var contact ContactInfo
_, err := client.Beta.Messages.New(context.Background(), anthropic.BetaMessageNewParams{
	Model:     anthropic.ModelClaudeOpus5_6,
	MaxTokens: 1024,
	Messages: []anthropic.BetaMessageParam{
		anthropic.NewBetaUserMessage(anthropic.NewBetaTextBlock("John wants an Enterprise demo. Extract the details.")),
	},
	OutputConfig: anthropic.BetaOutputConfigParam{
		Format: anthropic.BetaJSONOutputFormatParam{Schema: &contact},
	},
})
if err != nil {
	panic(err)
}
fmt.Printf("%#v\n", contact)
```